**`forward_subagent_text` (Claude Agent SDK for Python)**

`forward_subagent_text` is a `bool` on `ClaudeAgentOptions` that defaults to `False` and requires Python Agent SDK 0.2.140 or later. When set to `True`, it forwards the text blocks and thinking blocks of subagents in the message stream. Left off, Claude Code omits both kinds of block for a subagent that runs in the foreground.

```python
from claude_agent_sdk import ClaudeAgentOptions

options = ClaudeAgentOptions(forward_subagent_text=True)
```